The `tres-erp-rule-suggestions` skill (TRES Finance plugin) expands each account in `rules.json` into an object when it builds an `upsertRule` input. An entry such as `accounts.inventory_account: "uuid"` turns into `accounts.inventory: {"name": "...", "value": "uuid", "type": "..."}`, with the enrichment coming from `erp.allAccounts`. The six other account fields are enriched the same way and renamed as follows.

| rules.json | upsertRule |
|---|---|
| `income_account` | `income` |
| `expense_account` | `expense` |
| `fee_account` | `fee` |
| `gain_account` | `gain` |
| `loss_account` | `loss` |
| `unrealized_gain_loss_account` | `unrealizedGainLoss` |